Stability is the reason to be exact about versions when a Claude Messages API integration depends on an Agent Skill that Anthropic manages. Those pre-built Skills are not frozen, because each update is released as a new version. A request that must behave the same way over time names one specific release instead of following the newest. The value to supply is the Skill's date-format version, for example `20251013`, written as a quoted string in the `version` key even though it looks numeric.